A Model Context Protocol (MCP) server that wants to know which directories or files it should operate on, such as a set of repositories, can ask the client for them. The client holds these locations as root URIs, and the server is the side that sends the request. That request uses the method `roots/list` and the type `ListRootsRequest`, which protocol version 2026-07-28 marks as deprecated.